A platform engineer routes her team's model traffic through an internal gateway. Colleagues who try to continue saved conversations on a remote server report `Resumed sessions need Amazon Bedrock's own address, which isn't set on the host.`

This is a `/resume` error in Claude Desktop SSH remote sessions, and she applies whichever fix matches her host. If the launcher, through which Claude Code is started on the host, points requests at a proxy or gateway, it must send resumed sessions to Amazon Bedrock's own address. She also looks at three variables in the SSH user's environment on the host:

```text
AWS_ENDPOINT_URL
AWS_ENDPOINT_URL_BEDROCK
AWS_ENDPOINT_URL_BEDROCK_RUNTIME
```

Any of them that isn't an Amazon Bedrock endpoint should be unset. Before Claude Desktop 19.9903.0, the same message starts `A resumed session can only use Amazon Bedrock's own address`.